**Check files** is the Inference hooks option, turned on by an Owner of a Claude Enterprise organization, that causes file frames to be sent to your AI security server for an allow or deny verdict. Update the server first. One that returns allow for frame types it doesn't recognize will allow every file for as long as it lacks rules for the file frame.